Claude Desktop v19.56994.1 (2026-12-22) improved how the app starts on Windows 10 computers that show a blue screen when Claude opens. After such a blue screen, Claude starts in another way, which makes a repeat less likely. The alternative start has a cost: while Claude runs that way, the terminal in the Code tab and `!` commands don't work.